**`/config` availability in Claude Code**

`/config` belongs to Claude Code's terminal interface. The VS Code chat panel doesn't open it, and neither does the desktop app. In those two places you change Claude Code settings in one of two other ways: edit a settings file such as `~/.claude/settings.json`, or use that app's own settings. The terminal, the VS Code extension and the desktop app all read the same settings files when Claude Code runs on your machine.